**Diagnosing unavailable slash commands in Claude Code**

A session might refuse `/access`, `/tags`, `/project`, `/eval-builder`, `/claude-approvals`, `/big-bets`, `/notifications`, `/import` or `claude import`, ultrareview, and `/skill-doctor` along with its report in the **Stats** tab of `/plugin`. The same session can't enable `showNotificationPreviews`, and Pro, Max, or Ultra users lose `/restart`. It loses `/steward` and `/ship` as well, unless it runs v2.1.331 or later on a third-party provider or through a Claude apps gateway. This set of gaps is what Claude Code shows when feature-flag fetching, the retrieval of flags from Anthropic, is off.